A summary of activity across campaigns, automations, contacts and deals, delivered as a weekly marketing digest, is what the `/weekly-digest` command produces in the ActiveCampaign plugin for Claude. For a view limited to recent email campaigns, a different slash command generates a performance report containing metrics, trends and recommendations. That performance report comes from `/campaign-report`.